**`builtinBrowserDataImportEnabled` (Claude Desktop, third-party deployments)**

`builtinBrowserDataImportEnabled` arrived in Claude Desktop v20.12914.0 (2026-12-31) for third-party (3P) deployments, off by default. With `builtinBrowserEnabled` also on, it let users import another browser's cookies into Claude's built-in browser, plus saved site data from Chrome-based browsers. Claude could then use those sites signed in as the user. Two limits applied: on Windows, Firefox was the only browser that could be imported, and the setting was not available with the Enterprise Admin Console.